**Q: On Claude Platform on AWS, I believe a Workspace's `external_key_id` is simply the ARN of my KMS key. Have I got that right, and are there limits on which key I can use?**

Yes. On Claude Platform on AWS, the `external_key_id` value for an AWS KMS key is the key's ARN. The documentation of the `anthropic_workspace` data source in the Anthropic Terraform provider attaches two conditions. First, your organization's own key must be a single-Region key, and it must be in the same Region as the Workspace. Second, if that key is outside the Workspace's AWS account, it can be attached only by updating an active Workspace. Keep in mind that the field is write-once, so an attached key cannot later be detached or replaced.